**Checking a tau2-bench install in 1-2 minutes**

Confirming that a fresh tau2-bench install is wired correctly takes 1-2 minutes, and the terminal may stay quiet in that time while the agent and the simulated user trade turns. The check stays cheap because it runs one task for one trial:

```bash
tau2 run --domain airline --agent-llm anthropic/claude-haiku-4-5 --user-llm anthropic/claude-haiku-4-5 --num-tasks 1 --num-trials 1
```

`TAU_BENCH_SETUP.md`, from Anthropic's "Picking the Right Model" workshop, asks attendees to run this before the session and calls it the smoke test.